**DNS works fine on my laptop, so my MCP server's hostname can't be why claude.ai fails to connect. Right?**

That result doesn't settle it. Claude Code and `curl` connect from your machine, while claude.ai connectors connect from Anthropic's servers over the public internet, so a hostname can resolve differently for them. Run the lookup from a network outside your own:

```bash
dig +short your-server.example.com
```

What comes back must be a globally routable address. Claude rejects a connector whose hostname resolves to private ranges such as `10.0.0.0/8`, `172.16.0.0/12` or `192.168.0.0/16`, to carrier-grade NAT (`100.64.0.0/10`), to loopback or link-local addresses, or to a mix of public and non-public addresses. Connectors are IPv4-only, so the hostname also needs a public `A` record.